# Changing the content cap for destination spans and SDK spans

Moving off the default 0.75 MB of content per Claude OpenTelemetry span is done in the Console or in SDK configuration. For a destination, choose **Full content** for **Span content** as you add it in the Claude Console; **Maximum content size in MB** is then under **Advanced** within **Traces**. For the Anthropic SDK, Go uses `option.WithOpenTelemetryTracesMaxContentBytes()`, C# uses `Traces.MaxContentBytes`, and PHP, Java, and TypeScript use `traces.maxContentBytes`. All of these are language forms of `traces.max_content_bytes`.